An airline lounge's menu-writing service has grown a tangle of client code that picks another model when the first one doesn't deliver. The developer would rather let the API handle that, and hasn't decided between Claude Platform's stock behavior and a custom list.

Server-side `fallbacks`, in beta on the first-party Claude API, takes either the `"default"` value or an array. Beta `server-side-fallback-2026-07-01` covers both forms, so the choice can change later without swapping betas:

```json
{
  "fallbacks": "default"
}
```

Beta `server-side-fallback-2026-06-01` is listed only for the array form and shouldn't be paired with `"default"`.

The first-party API is the only confirmed home for the feature. Amazon Bedrock, Vertex AI and Microsoft Foundry don't support it, and on Claude Platform on AWS it is unconfirmed, so the SDK middleware is used there.